A developer building a recipe assistant in Ruby wants Claude to follow standing instructions on every call, such as answering in metric units. She has been pasting those instructions at the top of each user message, because she wasn't sure what the Anthropic Ruby SDK calls the system prompt.

The parameter on `client.messages.create` is `system_:`, with a trailing underscore. The underscore keeps the name from shadowing Ruby's built-in `Kernel#system` method. Its value is an array of text blocks. She doesn't have to build SDK objects for those blocks, since plain Ruby hashes are accepted through the SDK's `OrHash` type alias.

```ruby
message = client.messages.create(
  model: :"claude-opus-5-6",
  max_tokens: 16000,
  system_: [
    { type: "text", text: "Give all quantities in metric units." }
  ],
  messages: [{ role: "user", content: "How do I make flatbread?" }]
)
```